The Darwinbox MCP server gives managers a view of their teams from inside Claude. Its listing in the Claude marketplace says that managers can review three things held in the Darwinbox HR platform: team attendance, goals and reportees, meaning the people who report to them. A manager sees only what their Darwinbox role permissions already allow.